**Client flags in the MCP Inspector**

`--catalog`, `--config`, `--server-url`, `--transport`, `--method` and the OAuth flags are client flags in the MCP Inspector, the testing and debugging tool for Model Context Protocol (MCP) servers. They are defined by the client (Web, CLI or TUI), not by the `mcp-inspector` launcher, which owns only the mode flag and `-h` / `--help`. The three clients do not all define the same set of flags.